**A conversation about upgrading a refactoring agent on the Claude API**

Two engineers met in mid-September 2025 to update an agent that they had built in June on Claude Opus 4.

**Priya:** I want to move it to Claude Opus 4.1. Anthropic launched it on August 5 as an incremental update to Opus 4, with enhanced capabilities and better performance.

**Tomás:** Check our sampling settings first. We send both `temperature` and `top_p`, and on Claude Opus 4.1 you can specify one or the other, not the pair.

**Priya:** I'll remove one. The next problem is large files. We have no say over where the text editor tool cuts off a view.

**Tomás:** The July 28 version, `text_editor_20250728`, added an optional `max_characters` parameter for exactly that. It controls the truncation length when viewing large files, and that release also fixed some issues from the earlier versions.

**Priya:** What about running things? My notes say the code execution tool handles only Python, and half of our scripts are shell.

**Tomás:** Your notes describe the original tool. Version 2 launched on September 2 and replaced it with Bash command execution and direct file manipulation, and it can write code in other languages. It launched in beta, so mark it that way in the design review.

**Priya:** With three changes at once, I need to trace failures. Our logger saves response bodies but drops headers, so we've been losing the `request-id` value that identifies each request.

**Tomás:** Since August 19, error response bodies include the request ID directly. The `request-id` header still exists alongside it, so our saved error bodies now carry the ID without any logger change.